**I started linking our cloud account yesterday and I can see it on the Linked accounts page, but my co-admin swears it isn't there as linked. Who's right?**

Your co-admin, if verification hasn't succeeded yet. In Anthropic's Verification Portal, an unfinished linking attempt lives only in the browser where you started it, which means other admins see the account as not linked until verification passes.

Open the account from **Linked accounts** and read its status. Two statuses tell you that no link exists yet:

- **Waiting for verification**: click **Continue verification** to pick up where you stopped.
- **Verification failed**: click **Retry verification** to make another attempt.

Seeing the account in your own list is therefore no proof that it's linked.